**I've heard MSApps Mac Agent Hygiene wipes out every old git worktree it finds, even ones with work I haven't pushed. I've got a few experiments sitting around uncommitted, so is that true?**

No, the condition is narrower than that. A git worktree is an extra working directory attached to a repository, and MSApps Mac Agent Hygiene, a plugin in the Claude marketplace, reaps only stale worktrees that are both clean and already pushed. A worktree holding uncommitted changes is not clean, and one with unpushed commits is not already pushed, so neither fits the description of what the plugin removes. Its "Plan first, apply on confirm" approach also means a plan comes before any removal. The `/hygiene-status` command reports on stale worktrees as part of its snapshot of the Mac.